Mary, a plugin for working with the fact record of a matter from Claude, makes a specific claim about its answers in its Claude Marketplace listing: "Every answer comes from your documents with the source cited, including what was left out, and why." By that description, an answer from Mary draws on the user's own documents, cites where the information came from, and accounts for omissions along with the reasons for them.